Owner and Primary Owner are the roles that update a Claude IP allowlist for MCP tunnels in Claude Enterprise. When the organization has such an allowlist, it applies to connect tokens as well as setup tokens. A person in one of those roles therefore adds the egress address, meaning the address that outbound traffic leaves from, of each cluster, host, or forward proxy that the tunnel deployment uses.